**Which channels Claude Tag can post into**

Claude Tag can post into another channel only if it is a public channel in the same Slack workspace with Claude as a member. Slack Connect channels and channels shared across workspaces are excluded, wherever you ask from. A channel that includes guests qualifies only when the **How should Claude work in channels with guests** setting covering it is **Full access**. If Claude isn't a member and you are asking from a channel, send this from inside the target channel:

```
/invite @Claude
```

When you ask from a DM, approving the post adds Claude to the target channel.